The proxy in front of a construction firm's estimating agents reads its key from a custom header called `X-Proxy-Key`, and it keeps turning calls away. The developer had considered adding a header-rewriting hop.

A self-hosted Claude Managed Agents server with `inference.provider: gateway` can place the credential where the proxy looks. `inference.credentials.send_as.header` names the request header that carries the model gateway's credential, and it defaults to `Authorization`. `inference.credentials.send_as.scheme` is the word placed before the credential, `Bearer` by default.

```yaml
inference:
  provider: gateway
  credentials:
    send_as:
      header: X-Proxy-Key
```

The `Bearer` default belongs to `Authorization` only. Under any other header the default is no scheme, so the configuration above sends the bare credential. If the firm's proxy wants a word in front of the key in its custom header, set `send_as.scheme` explicitly.